**Examples Pattern**

The Examples Pattern is an output pattern described in `output-patterns.md`, a reference file of the skill-creator skill in Anthropic's GitHub repository anthropics/financial-services. It is meant for skills where output quality depends on seeing examples. To apply it, the skill author provides input/output pairs in the skill, each showing a sample input together with the output wanted for it. It is listed alongside the Template Pattern, which provides templates for the output format.